Ben, a QA analyst, has just finished testing several summarization prompts for Claude with Promptfoo, the open source toolkit for evaluating large language models. He opened the raw results in a spreadsheet and finds the long cells hard to browse.

Promptfoo can present the results in a dynamic way. The Claude Cookbook guide "Summarization with Claude", which uses Promptfoo to evaluate summaries of legal documents, gives this command:

```
npx promptfoo@latest view
```

Order matters: the command is for use after an evaluation has run and created some results. Ben already has results, so he can run it now. A teammate starting from scratch would need to complete an evaluation first. The guide also shows a second route in Python, reading a results CSV into pandas and plotting pass rates and score distributions in a notebook.